**Decision guide: which key, and when to send `organization_id`, for List Connector Requests**

List Connector Requests (`GET /v1/organizations/connector_requests`) returns the connectors that members have asked for in claude.ai's connector directory, grouped as one Connector Request per connector. It is part of the Claude API's Connectors API, in beta for Claude Enterprise organizations only; Claude Platform (Claude Console) organizations and organizations with HIPAA readiness enabled cannot use it.

**Which credentials work?**

| Key type | Scope | Condition |
|---|---|---|
| Admin API key | `read:connectors` | none further |
| Admin API key | `read:org_audit` | none further |
| Compliance Access Key | `read:compliance_org_data` | only while the Compliance API is enabled |

**Reading the key's own organization.** Any of the three works. The optional `organization_id` query parameter can be left out, unless the key has no organization of its own, in which case it must be sent on every call.

**Reading a child organization.** Pick a `read:org_audit` or `read:compliance_org_data` key that was created for all of a parent organization's linked organizations. Such a key can name a child of that parent in `organization_id`, as a UUID or an `org_`-prefixed ID, and the API then reads that child instead of the organization where the key was created. Every other key, including one with only `read:connectors`, may pass just its own organization's ID.

**What a wrong value returns.** A value in neither format gets a 400. A 404 results from an organization that is not a child of the key's parent, from one where the Connectors API is not available, or from another organization named by a key restricted to its own.